**Q: My Code sessions in Claude Desktop reach a server over SSH through a jump host, and the route is slow to come up. The jump host's sign-in dialog also used to vanish before I finished. Has either improved?**

Both changed in Claude Desktop v4.4212.0 (2026-10-29). On Mac and Linux, SSH connections that go through a proxy command or a jump host got a longer second try, which gives a slow route time to come up. That longer try applies where your SSH config sets no `ConnectTimeout`, so check your config for that option. The same release stopped the sign-in dialog for a jump host (`ProxyJump`) from closing after 30 seconds.